**Disk on our runner keeps filling up under `_sessions/`**

*What is this directory, and why doesn't it empty when sessions end?*

A Claude Code self-hosted runner (public beta on Team and Enterprise plans) creates entries under `<base-dir>/_sessions/` for each session, such as the Claude config directory with a local copy of the transcript, any uploaded files, and the session directory with whatever Claude wrote there. By default the runner leaves them when the session ends. On a disk that outlives the runner process, meaning a persistent `--base-dir` or restarts on the same filesystem as in the Docker Compose recipe, they accumulate, so size the volume for that growth. Be aware that every session runs as the runner's own user, so any later session on that disk can read them.